Catching up on a busy public channel does not require writing a message in it. With Claude Tag, you can tell Claude the channel's name in a direct message (DM), and Claude will search that channel and report back in the DM. Any public channel in the workspace can be searched this way once you have named it, and the channel itself gets no post from you.